Writers using a fiction drafting app wait on a blank screen until a whole scene appears at once. The developer wants text to show as it is written and wants to handle the case where a passage is stopped midway.

Message streaming delivers a Messages API response incrementally, as server-sent events, while it is generated. The app renders each piece on arrival.

A stream can also be stopped by streaming classifiers for a possible policy violation. Claude Platform calls this a streaming refusal, and the streamed response then ends with `stop_reason` `"refusal"`. The app should read `stop_reason` when the stream ends, and on that value tell the writer the passage was stopped, so the partial scene is not presented as finished.